**A comparison that mixes two populations**

Suppose a prompt variant for a Claude app was scored on 20 selected cases while the baseline was scored on all 150. Setting those two numbers side by side is invalid, since they describe different populations. After trimming an eval, compare like with like. Each iteration round uses the selected cases, called the top K. The complete input set is used one time for the baseline and one time for the final winner, which confirms the outcome.